The bucket policy of an Enterprise Frontier Safeguards (EFS) S3 bucket refuses each IAM role whose name begins with `anthropic-efs-`. It exempts only roles that are in the same AWS account, have no path, and have names beginning with `anthropic-efs-<RoleDigest value>-`, where `RoleDigest` is the stack's 20-character role-name parameter. A customer's own role that needs the bucket, including the one that deploys the CloudFormation template, must have no `anthropic-efs-` in its name or its path.